`GetMeetingInterpretationController()` and `GetMeetingSignInterpretationController()` are distinct getters in the Zoom Windows Meeting SDK: the first is for language interpretation and the second is for sign language. A similar split exists between `GetMeetingRemoteSupportController()`, for remote support, and `GetMeetingRemoteController()`, for remote control. All four appear as separate entries in the controller list for SDK v6.7.2 in the Zoom plugin of Anthropic's knowledge-work-plugins repository.